**`inference_geo` pins are never grandfathered**

An `inference_geo` pin in Claude Managed Agents earns no exemption by having been valid earlier. The pin fixes the geography that serves an agent's model requests, and it must stay within the workspace's `allowed_inference_geos`. Should that allowlist later narrow so that the pinned value is excluded, two things follow: new sessions cannot be created from the agent, and sessions already running refuse further turns. Pins are never grandfathered because workspaces rely on them for compliance.